**Clone timeouts caused by large git submodules**

Large git submodules in a plugin marketplace repository (the catalog Claude Code installs plugins from) can exhaust the default 120-second clone limit by themselves, ending in `Git clone timed out after 120s`. This happens on older releases of Claude Code, which download all of a repository's submodules. The fix is an update: the fetch is limited to submodules containing plugin files starting with v2.1.295.